The custodian read in the `/pre-meeting` skill of Anthropic's Claude for Financial Advisors plugin has two groups of fields: those shared with the portfolio platform and those only the custodian gives. It carries both groups when no portfolio platform is connected. It also carries both when the portfolio system only runs reports; then the advisor isn't asked which system is the book of record, and the reports still run for what a custodian doesn't report. If the advisor names the portfolio platform as book of record, the custodian is read for the custodian-only group alone.